**How to classify tickets on Claude Haiku 5.5 with thinking disabled (Python)**

Claude Haiku 5.5 can answer a Messages API request with no thinking, meaning no reasoning before the answer. A one-label classification is the kind of short, routine task where this saves time and tokens. Tasks with several steps lose quality when thinking is off, so keep the setting away from them.

1. Pick the value that the model accepts. For Claude Haiku 5.5 it is `"disabled"`, available at `high` effort or lower. Claude Opus 5 takes the same value under the same effort limit.
2. Pass a `thinking` object that contains only `type`. With `"disabled"`, no other field is accepted in that object.
3. Read the text blocks from the response.

With the Anthropic Python SDK:

```python
client = anthropic.Anthropic()

prompt = (
    "Classify this support ticket as billing, bug, or feature "
    "request. Reply with the label only: I was charged twice "
    "for my March invoice."
)

response = client.messages.create(
    model="claude-haiku-5-5",
    max_tokens=1024,
    thinking={"type": "disabled"},
    messages=[{"role": "user", "content": prompt}],
)

for block in response.content:
    if block.type == "text":
        print(block.text)
```

A sample run printed `Billing`.

Under `"disabled"`, Claude Haiku 5.5 doesn't think at any point in the turn, and the response holds only text and tool calls. Don't assume that the value carries over to another model. The Messages API has two values for turning thinking off, `"disabled"` and `"between_tools"`, and a given model accepts one of them or neither.